# What limits the help that AI agents can give defenders

In its December 18, 2026 article "Seven security projects for defenders to start now," Anthropic stated that it remained optimistic that AI will favor defense in the long run. The author, Cybersecurity Lead Michael Moore, named two factors that determine how much agents can help: what data they can reach, and how safely the organization can ship changes. The seven projects he describes are meant to improve both factors.

The migration to post-quantum cryptography (PQC) illustrates the pattern. It begins with an inventory of where cryptography is used, and Moore says that agents can do much of the searching. They scan code and configurations for cryptographic libraries, algorithms, and certificates, and they can update the inventory as systems change.

Finding the cryptography is only the start, and Moore notes that the migration depends on the other projects. It gets shorter when an organization has a good inventory, when certificate and key rotation is automated, and when there is a fast, safe path to production.

Moore attaches a metric to each project, including the first three. Observability is tracked by how long a team needs to answer its 10 incident questions, meaning the questions it would need answered in the first hour of an incident. The estate map is tracked by the share of assets that have a verified owner and a recent update. For resilience, the measure is the time required to rebuild a critical service from scratch.